**Q: New admin here. I have a GCP project, a region and a credentials file for Vertex AI. Where does each of them go in Claude Desktop on 3P?**

Each has its own managed-configuration key in Claude Desktop on 3P (third-party). The project goes in `inferenceVertexProjectId`, which the app calls GCP project ID. The region goes in `inferenceVertexRegion` (GCP region). For the credentials file, `inferenceVertexCredentialsFile` holds the path, and its label is GCP credentials file path. The group also includes `inferenceVertexBaseUrl`, labeled Vertex AI base URL.

Several app labels say "GCP" while the key names say "Vertex", so search for `inferenceVertex`. All four are Connection keys with the Admin Console badge, so they also work with that kind of deployment.